**Does the Claude Tag API accept any GitHub repo that my own account can see?**

No. What matters is the reach of Claude's GitHub App within a GitHub organization that's connected in claude.ai. If you add a repository entry to a Bundle and it names nothing the App reaches there, the request fails with `400` and `repository_not_available`.

The response identifies the offenders: `error.details.repositories` lists each entry that couldn't be reached. For every one, check two things. Look at the connection in claude.ai to see that the GitHub organization is connected, and look at the App's installation to see that it covers the entry. These rules belong to the Claude Tag API beta, available to Claude Enterprise organizations only.